**Q: Why does everyone tell me to cut output tokens when my Claude API calls feel slow? I assumed the prompt length was what mattered.**

A Claude model writes its output tokens one at a time, so the time to finish a request grows with each token it produces. Any token the model doesn't write comes straight off that time, and this includes thinking tokens, not only the visible reply. Prompt length matters in a different place: uncached input tokens add to time to first token (TTFT), the wait before output begins. When the wait you care about is the whole task, most of it usually goes to writing output, which makes fewer output tokens a direct way to finish sooner.